Paying twice to write a prompt cache is expected when a cached request is refused in a Claude batch and then resent to another model. Consider batch requests that share a long cached set of instructions: if a safety classifier declines some of them, their retries are charged for writing that cache anew. The reason is that a refusal inside Claude Message Batches comes with no token for fallback credit.